The append-only checklist for Claude Sonnet 5.6 keeps Messages API conversations free of edits to earlier content, which by default cause a 400 error when thinking blocks are sent back. It has four steps:

1. Check the code for edits. A product such as the Claude Agent SDK that manages the history might leave nothing to change.
2. Replace each edit. Instructions or tools, for example, can be changed without one.
3. Pin the tool list of any MCP server whose list can change.
4. Test on Claude Sonnet 5.6, outside a batch.